**Python: `Anthropic(middleware=[BetaRefusalFallbackMiddleware(...)])`**

The `middleware` argument of the Python `Anthropic` client accepts `BetaRefusalFallbackMiddleware`, which takes a list of fallback entries and retries refused requests on them. Below, Claude Opus 5.5 is called in fast mode, and a refusal goes to Claude Opus 4.8 at standard speed because `None` removes `speed` from the retry. `response.model` identifies the model that served the response.

```python
from anthropic import Anthropic, BetaRefusalFallbackMiddleware

client = Anthropic(
    middleware=[
        BetaRefusalFallbackMiddleware([{"model": "claude-opus-4-8", "speed": None}]),
    ],
)

response = client.beta.messages.create(
    model="claude-opus-5-5",
    max_tokens=1024,
    speed="fast",
    messages=[{"role": "user", "content": "How do I validate input lengths in C?"}],
)
print("Served by", response.model)
```